**Is there a cheat sheet for hotkeys in the Code tab of the Claude Desktop app? I keep reaching for the mouse.**

There is one built into the app. While you're in the Code tab, which is where Claude Code lives inside Claude Desktop, press **Cmd+/** on macOS or **Ctrl+/** on Windows. That brings up the full list of keyboard shortcuts that the Code tab supports, covering actions such as starting sessions, toggling panes and opening menus. Keep in mind that the list is for the Code tab specifically. If you only memorize one key combination, make it this one, since it lets you look up the rest whenever you need them.